By Friday, Ruben's Slack channel with Claude holds a dozen open threads. He manages customer onboarding, and he ends each week scrolling back to work out what finished and what quietly stalled.

A scheduled digest from Claude Tag replaces the scrolling with a weekly summary of where the threads stand. He posts this once in the channel:

```text
@Claude every Friday at 3pm Pacific, post a digest of this channel: what closed this week, what's still open, and what hasn't moved in five days. Skip anything with a ✅ reaction.
```

The concrete threshold, five days without movement, makes stalled work show up without his asking for it. When he considers an item done, he reacts ✅ and the digest drops it. The message names a timezone because Claude Tag schedules run in UTC.